**`resources/subscribe` and `resources/unsubscribe` removed by SEP-2575**

`resources/subscribe` and `resources/unsubscribe` are removed from the Model Context Protocol (MCP) by SEP-2575, created 2025-06-18. Resource subscriptions are inherently stateful, since the server must remember which resources each client subscribed to. Clients instead declare resource URIs in the `notifications` param of a `subscriptions/listen` request, and the server sends `notifications/resources/updated` on the listen stream for matching resources. The proposal is Final and historical; the current MCP specification is authoritative. The `notifications` param has this shape:

```ts
notifications: {
  toolsListChanged?: boolean;
  promptsListChanged?: boolean;
  resourcesListChanged?: boolean;
  resourceSubscriptions?: string[];
};
```